Adaptive thinking, in which the model decides how much to think as steered by effort, comes in two designations. It is always on for Claude Fable 5.2, Claude Opus 5.6 and Claude Sonnet 5.6. Claude Sonnet 5.5 and Claude Haiku 5.5 also think adaptively, but without the always-on designation. Extended thinking should not be confused with either case: that name refers to the manual `budget_tokens` mode on earlier models.